`GET /v1/compliance/organizations` is the "List organizations" endpoint of the Claude Compliance API. It lists the organizations that sit under the parent organization. Its path has no path parameters. The response type is `OrganizationListResponse`, an object that the API reference describes as "Information about an organization."

```
GET /v1/compliance/organizations
```